**Q: What's the Python way to put the output of `read_resource()` next to my instructions in a single user turn to Claude?**

Convert it with `mcp_resource_to_content` from the Anthropic Python SDK's `anthropic.lib.tools.mcp` module. The function turns a Model Context Protocol (MCP) resource into a Claude API content block, so it can sit in the user message's `content` array beside an ordinary text block.

```python
from anthropic.lib.tools.mcp import mcp_resource_to_content

resource = await mcp_client.read_resource(uri="file:///path/to/doc.txt")
response = await client.beta.messages.create(
    model="claude-opus-5-6",
    max_tokens=1024,
    messages=[{
        "role": "user",
        "content": [
            mcp_resource_to_content(resource),
            {"type": "text", "text": "Summarize this document"},
        ],
    }],
)
```

`mcp_client` is the MCP session you manage, and `client` is an `AsyncAnthropic` instance. A content type or MIME type that the Claude API doesn't support makes the conversion fail with `UnsupportedMCPValueError`.